# Questions about the limits on routines in the oncall-kit

These answers describe `templates/routines.md` in Anthropic's oncall-kit, a reference implementation that is not maintained. A routine is a standing instruction to Claude that a person pastes into the team's incident channel.

**Can all the routines be installed in any order?**
No. The template puts read-only routines first and paging last. Paging waits until after the shadow period, the stretch in which Claude's diagnoses are posted in a review channel and graded daily.

**Why are the routines so short?**
They are meant to be thin. A routine fixes when and where work happens, while `ONCALL.md` and the skills, which are markdown files that each tell Claude how to do one job, govern how. To anyone tempted to put a threshold or a format into a routine, the template says: "stop — that's policy, PR it into the repo instead."

**May Claude set up alert rules?**
It may propose and tune them, and that is the whole of its role in detection. That covers starter rules for new services, along with coverage gaps and tuning that come out of the post-incident loop. Humans always do the installing, in the real alerting tool, where the rules cannot die silently.

**Do the routines spend tokens around the clock?**
The kit is built to keep that spend low. Nothing in it polls fast. The handoff happens once a week, and the alert-watch routine is driven by events, which means it costs nothing when no alert fires. A storm of alerts becomes one batched triage.

**How is a fix checked afterwards?**
Verification is three bounded checks. The kit does not use a polling loop for it.